Before an iOS app can join a Zoom Video SDK session, it has preparation to do in a set order. The token comes first, and the app obtains it by asking its backend. SDK initialization follows, together with attaching delegates, which are the objects that handle callbacks from the SDK. Joining happens only after that. This order is set out in the iOS Lifecycle Workflow page of the Zoom plugin, a partner-built Claude plugin for planning, building and debugging Zoom integrations.